# Worked example: exact model matching in Claude Code

The `availableModels` setting lists the models that Claude Code users may select, and `availableModelsMatch` controls how its entries are compared with model IDs. An administrator deploys the following in `managed-settings.json` to allow Opus 5 and Sonnet 5 while excluding every later release of both:

```json
{
  "availableModels": ["claude-opus-5", "claude-sonnet-5"],
  "availableModelsMatch": "exact"
}
```

**Preconditions.** Machines need Claude Code v2.1.283 or later. `availableModelsMatch` works only in managed settings. Placed in user, project or local settings, or passed with `--settings`, it is ignored with a warning.

**A developer asks for `claude-opus-5-5`.** Under `"exact"`, the entry `"claude-opus-5"` permits Opus 5 only, so this ID is not permitted. Under `"prefix"`, the default, it would be, because the ID extends the entry with another segment.

**A developer chooses Default.** The list names at least one model, so the Default option is limited to the listed models.

Three variations show how other entries behave under `"exact"`:

- **Adding `"claude-opus-4-5"`.** This entry also permits the dated Anthropic model ID `claude-opus-4-5-20251101`, so the dated form needs no entry of its own.
- **Using the alias `"opus"` in place of the Opus ID.** A family alias still permits the whole family, unless another entry names a model in that family. Exact matching alone doesn't pin an alias to one version.
- **Adding `best`, `opusplan` or `default`.** Claude Code ignores these three entries.